**Worksheet: ruling out causes when your request logs are thin**

Use this worksheet for a Claude API conversation on a model with preserved thinking, such as `claude-fable-5-2` or `claude-opus-5-5`, in which a thinking block fails the prefix check. Failing means that something before the block changed after Claude produced it.

**Part A. Choose how the failure is reported.** Send the beta header `thinking-binding-controls-2026-08-01` and set `thinking.block_binding.prefix_mismatch_behavior`. One change to the prefix yields two different results:

| Value | Result |
|---|---|
| `"drop_block"` | A response whose `input_transformations` array has `thinking_dropped` entries |
| `"error"` | A 400 error containing "The block is bound to a different conversation" |

Without request logs, send the failing request again with `"error"`. The message can go on to a sentence that says what differs. That sentence isn't always present.

Sentence found: ______

**Part B. The error names no change.** Compare the requests yourself, and answer this question first: did the code send a compaction block without removing the messages that it summarizes? That is one cause of the error.

Compaction block and its summarized messages sent together: yes / no

**Part C. The comparison shows nothing.** Matching `system`, `tools`, and `messages` do not clear the conversation. Mark each remaining cause as you check it.

- An image URL now serves different content: yes / no
- A document URL now serves different content: yes / no
- An MCP server's tool list changed: yes / no
- A thinking block was left out: yes / no
- A thinking block was moved: yes / no
- A thinking block that had been removed was put back: yes / no

Any "yes" in part B or C is a candidate for the change that invalidated the block.